A developer at a translation service is about to apply so that her company can offer business customers their own controlled storage for retained Claude prompts and responses on Amazon Bedrock. She wonders how Anthropic will know that the AWS account named in the application really belongs to her company.

The answer is outbound identity federation, and turning it on is the first step in applying to be an Enterprise Frontier Safeguards (EFS) platform. A platform is a company that serves Claude to its own customers through Amazon Bedrock. With federation on, AWS can confirm to Anthropic that the account is the applicant's.

She runs this AWS CLI command in the account meant for customer traffic:

```bash
aws iam enable-outbound-web-identity-federation
```

The setup calls for AWS CLI 2.42.0 or later. Starting the application comes next, once this command has run.